**Comparison: the governance primitives in general and in the Claude Cowork example**

Anthropic's webinar "Secure the Advantage: A CISO's Guide to Agentic AI," an on-demand session with Anthropic's Deputy CISO (chief information security officer) Jason Clinton, treats governance primitives, the basic controls for governing AI agents, in two ways. It lists them as a general learning topic under the heading "The governance primitives that matter," and it names them in connection with one product, Claude Cowork. Anthropic's wording differs slightly between the two lists.

| General list | Claude Cowork example |
|---|---|
| Scoped permissions | Scoped access |
| Egress control | Network egress controls |
| Telemetry routing | SIEM-routed telemetry |
| Admin-paced rollout | Admin-paced rollout |

SIEM is short for security information and event management, and egress refers to outbound traffic.

The two treatments serve different purposes. For the general list, the webinar promises to cover what good looks like in practice and which questions security leaders should ask their vendors. Claude Cowork, by contrast, is Clinton's illustration of how such primitives can ship alongside the capabilities themselves.

Claude Cowork is only one example. Anthropic states that the session "goes beyond any single product" and describes it as a working framework for how security leaders should think about agent governance.